# Worked example: clearing a task list inside claude.ai

Priya has connected her task tracker to Claude. It is an interactive connector, meaning that Claude can display an app from the service within the conversation, where she can click, filter, or edit without switching to another site.

She starts by selecting **+** in the message box and looking for the connector under **Connectors** or **Plugins**. Its toggle is off, so she turns it on and types "Show my open tasks". Claude asks whether it may use the tool. **Always allow** would stop Claude from asking about this tool next time, but Priya selects **Allow once**, and the tracker's app appears.

This particular app has a full-screen button, which she uses to give it more room. The message box remains on screen, so she can continue asking Claude questions while she works through the list.

Before checking off her first task, Priya pauses over an unfamiliar button. An app can use its own connector's tools without showing any prompt, for instance when she selects something in it, as long as the action falls within the access she allowed when connecting the connector. The change can reach the tracker immediately. She therefore finds out what the button does before selecting it, just as she would on the tracker's own site.

Later she asks Claude for a different project, and Claude adds a new copy of the app to the conversation. The first copy is still where it was, but it can be out of date, so Priya does the rest of her work in the newest one.